A smart home hub has 40 lighting tools among several hundred device controls. Its developer reads the logs and notices that a lookup for lighting brought back only five of them. She wonders whether the other definitions are broken.

Five is the default for the Claude API's tool search tool, which lets Claude find and load tool definitions on demand. Each search returns up to 5 matching tools unless a different count is requested, so the short list doesn't by itself point to faulty definitions.

The count is controlled by `limit`, which Claude can set in its search input to any integer from 1 to 10,000. A value of 40 would leave room for the whole lighting group, and a value of 1 would narrow the result to a single tool. The field belongs to the search call that Claude writes.